**Questions from a Claude Max subscriber who bought the plan on a phone**

*I subscribed through Claude for iOS. Do I still get Claude API credits?*

Yes. An eligible plan bought through Claude for iOS or Claude for Android qualifies for the monthly credits. Max is eligible, along with Ultra and Team.

*Where do I claim them?*

Use a web browser and go to claude.ai. The credits are claimed there, including for plans purchased on mobile.

*I subscribed yesterday. Can I claim today?*

Not yet. New subscribers need 7 days on an eligible plan first, and the plan must remain active and in good standing. A friend on Pro won't be able to claim at all, since Free, Pro, and Enterprise are left out.

*How much will I receive?*

Max includes $100 USD of API credits per month. For comparison, Ultra includes $200 USD.

*When do they arrive, and can I save them up?*

Expect them each billing cycle, soon after your plan payment goes through. An annual plan receives them every month. They can't be accumulated: whatever is unused at the end of the cycle (or the month, on an annual plan) expires.

*How do I see what I have?*

Credits go to the Claude Console organization linked to your plan. In the Console, open the Billing page (`platform.claude.com/spending/billing`). The **Promotional credits** section shows how much you were given and the date it expires.